**Putting Claude Code inside a product**

Mei is a founder building a developer tool in Python. Her prototype launches the `claude` command as a subprocess and reads its text output, which feels clumsy for a feature her customers will use.

The Agent SDK fits her case. It is a library that embeds Claude Code inside your own TypeScript or Python applications. It is the same engine as the Claude Code CLI, only callable from inside the product, so Mei's code can call a `query` function and handle the messages that Claude streams back.

The SDK is the last step on Claude Code's automation spectrum. Cloud scheduled tasks (research preview) are the default for repeat work, and headless mode with `-p` suits piping data through a script. The Agent SDK is the choice when the work belongs inside your own product, as Mei's does.